C# developers who work with Foundry got a dedicated client in the Anthropic C# SDK on 2025-11-18. Two releases came out that day. The first, 10.0.1, renamed the package to `Anthropic` and made four breaking changes, but a Foundry client was not among its features. The release that introduced that client was version 10.1.0.